Sailors using a marina-finder app keep asking about harbor news, and the founder wants an AWS route to Claude that doesn't trail behind on new capabilities. He has been treating every cloud option as the same kind of reseller.

They fall into two groups. Amazon Bedrock, Google Cloud Vertex AI and Microsoft Foundry are the third-party platforms that serve Claude. Claude Platform on AWS is different: Anthropic operates it, and it offers same-day parity.

So AWS appears twice in his choices, once as Bedrock and once as Claude Platform on AWS, and the two support different features. The server-side web search tool, which suits harbor news, is GA on Claude Platform on AWS and not supported on Bedrock. He should still confirm each feature's availability on Claude Platform on AWS before writing code for it.